Before recommending a business-context add-on to her team, an analytics engineer at a hotel group wants to see exactly which actions it exposes to Claude. For Jedify, a plugin that supplies governed business context to users and AI agents, the Claude marketplace listing names 16 tools:

```
ask_a_research_question
ask_a_single_question
ask_an_agent
ask_questions
check_question_status
contextualize
create_share_link
data_collection_strategy
get_questions_data
get_semantic_layer_entities
list_agents
logout
run_sql_query
search_semantic_layer
stop_question
wait_for_completion
```

Four of the names begin with `ask`, and two mention a semantic layer: `get_semantic_layer_entities` and `search_semantic_layer`. The engineer can also see `run_sql_query`, `list_agents` and `create_share_link` among them. The list is in alphabetical order, running from `ask_a_research_question` to `wait_for_completion`.